Seat H12 at a small theatre was promised to two customers. The box-office agent holds seats through a function in the theatre's code, which reads a shared seat map, picks a free seat and writes the map back. It never misbehaved until the agent started juggling several bookings at once.

In a Claude Managed Agents session created with async tools, tool calls can run at the same time, and the client runs slow tools in the background so that it keeps reading the event stream. Protecting whatever those tools share is the client's responsibility. A lock does it in a single Python process:

```python
import threading

seat_lock = threading.Lock()

def hold_seat(call):
    with seat_lock:
        ...  # read the seat map, choose a seat, write it back
```

The same care applies to any file, counter or cache that more than one call touches.